The `rfq-to-quote` skill in Claude for Manufacturing tells Claude to find the plant setup first. From the task's own folder, and never using `cd` to enter the plugin, Claude is to run:

```
python3 -I <this skill's folder>/../../shared/scripts/plant_setup.py find
```

It is then to do the `setup_page_first` step, read the profile at `profile_path`, and read any rate at `rates_path`.